**Troubleshooting: `400` errors about unexpected fields when Claude Code uses an LLM gateway**

These errors appear when a gateway separates a body field from its beta header, or passes an Anthropic-format body to an upstream provider with another schema. The wording of the error points to the feature involved.

**`Extra inputs are not permitted`, with `context_management` in the request.** The `context_management` body field belongs with the context management beta header. This failure is common when a gateway accepts Anthropic-format requests and forwards them to Amazon Bedrock. Forward both parts, or set `CLAUDE_CODE_DISABLE_EXPERIMENTAL_BETAS=1`. Claude Code v2.1.304 or later retries on its own without the pair.

**The error names `output_config`.** That body field holds three kinds of settings: effort, structured-output format and task budget. Each has a beta header of its own. Amazon Bedrock and Google Cloud's Agent Platform upstreams answer a broken pair with a `400` that names the field, often worded `Extra inputs are not permitted`. The gateway fix is to forward the field together with its headers. Developers also have two client-side options:

- `CLAUDE_CODE_DISABLE_EXPERIMENTAL_BETAS=1` drops the format and task budget settings and leaves effort in place.
- `CLAUDE_CODE_DISABLE_STRUCTURED_OUTPUTS=1` drops only the format, and it requires v2.1.288 or later.

**The error names a tool schema field such as `strict` or `defer_loading`.** These beta fields pair with tool-related beta headers, and the upstream doesn't recognize them when the body arrives without its header. Forward the header along with the body, or set `CLAUDE_CODE_DISABLE_EXPERIMENTAL_BETAS=1`.